**Who does what: dividing MCP tunnel OAuth work on a Docker Compose deployment**

Getting OAuth sign-in to work for an MCP server behind a Claude Enterprise MCP tunnel touches the identity provider, the tunnel hosts and the connector. This plan assigns each part for a tunnel that runs on Docker Compose.

**The identity administrator decides whether the work is needed.** If the authorization server is public, publishes public endpoint URLs, and has no source-IP allowlist that blocks Anthropic, nothing further is required. Work goes ahead when the server is private and its metadata lists internal hostnames, which is usual, or when a public server's allowlist blocks Anthropic's outbound IP addresses. Claude's calls to the authorization server then travel through the tunnel. The administrator supplies the metadata, usually found at `/.well-known/oauth-authorization-server` or `/.well-known/openid-configuration`, and an address that serves only the OAuth endpoints if there is one.

**The tunnel operator adds the route on each host.** Two files change:

```yaml
# config/mcp-proxy.yaml
routes:
  auth: https://sso.example.corp:8443
```

```yaml
# config/tunnel-client.yaml
servers:
  - name: auth
```

These entries sit beside the ones already there. The narrow address matters because a route makes each path on its internal host and port available to Claude and to any process that can reach the proxy. Once the route is applied, Claude's calls to endpoints such as the token endpoint can use the route's tunnel hostname.

**An Owner or Primary Owner adds the MCP server's connector.** If the organization chose Tunnel OAuth configuration, the connector setting that holds the sign-in URLs, the Owner turns it on. The form then selects **Your own OAuth client**. Dynamic client registration is the other client option with this setting, so the Owner should learn from the identity administrator which of the two applies before opening the form.